**Building `anthropic.Anthropic` with Okta credentials**

`anthropic.Anthropic`, the Python SDK client, authenticates to the Claude API through Okta when its `credentials` argument is a `WorkloadIdentityCredentials` object, the class for Workload Identity Federation. Here `fetch_okta_token` is your function that returns an Okta JWT:

```python
import os
import anthropic
from anthropic import WorkloadIdentityCredentials

client = anthropic.Anthropic(
    credentials=WorkloadIdentityCredentials(
        identity_token_provider=fetch_okta_token,
        federation_rule_id=os.environ["ANTHROPIC_FEDERATION_RULE_ID"],
        organization_id=os.environ["ANTHROPIC_ORGANIZATION_ID"],
        service_account_id=os.environ["ANTHROPIC_SERVICE_ACCOUNT_ID"],
        workspace_id=os.environ.get("ANTHROPIC_WORKSPACE_ID"),
    ),
)
```

After construction, `client.messages.create(...)` is called in the ordinary way, for example with `model="claude-opus-5-6"` and `max_tokens=1024`.